Yuki's data engineers already have Google Cloud credential files on their workstations, and she would rather reuse them than issue a new key. In Claude Desktop on 3P with Google Cloud's Agent Platform (formerly Vertex AI), `inferenceVertexCredentialsFile` accepts any Application Default Credentials JSON format, so she can set it to an existing file's path. That includes an `authorized_user` file produced by:

```
gcloud auth application-default login
```

It also includes an `external_account` Workforce Identity Federation configuration, with two conditions. Its `credential_source` must be of type `file` or `url`, because `executable` sources are not supported. And separate tooling on the device must obtain the identity provider's token and write it to the configured location, since Claude Desktop does not perform that step.